**Q: I've never written a skill file and honestly the idea puts me off. I assume that even if I use Record a skill in Claude Cowork, I still have to write the file or at least a prompt at the end, right?**

No, you don't have to write either one. With Record a skill in Claude Cowork, Claude builds the skill from your screen recording, so neither a skill file nor a prompt is required from you. Your part is to carry out the task on screen while the recording runs and walk Claude through it. Claude then converts what it recorded into a skill that repeats your steps and that it can run again.